**`SandboxFilesystemConfig` (TypeScript Agent SDK)**

`SandboxFilesystemConfig` is the type of the `filesystem` property on `SandboxSettings`, the object passed as the `sandbox` option of `query()` in the TypeScript Agent SDK (`@anthropic-ai/claude-agent-sdk`). It holds the filesystem-specific read and write restrictions for sandbox mode. All four properties are optional arrays of file path patterns, and each defaults to `[]`. Two govern writing (`allowWrite`, `denyWrite`) and two govern reading (`denyRead`, `allowRead`).

```typescript
type SandboxFilesystemConfig = {
  allowWrite?: string[];
  denyWrite?: string[];
  denyRead?: string[];
  allowRead?: string[];
};
```